Summarization and querying are the last two stages of the Claude Cookbook knowledge graph pipeline, both run on `claude-sonnet-5-5`. Summarization writes profiles for the graph's hub nodes, synthesized across every document that mentions them, with structured time ranges and traceable key facts. Querying serializes a subgraph into text lines such as `(Buzz Aldrin) --[walked on]--> (Moon)` and passes it to Claude. Multi-hop questions are then answered with edge-level citations, grounded in the graph rather than in pretraining.